**Zero-height iframe in an MCP App**

A zero-height iframe makes an MCP App invisible in Claude, because the app needs a non-zero height to be seen. An MCP App is an app loaded in an iframe with a Model Context Protocol (MCP) tool call. The height can end up at zero when the app's container has no content yet, or when the app made this call:

```javascript
sendSizeChanged({ width, height: 0 })
```

To rule the problem out, check that the root element has explicit dimensions or holds content that gives it height.